**Q: I assumed Kody handles MCP events by push. Is that right?**

No. The community-maintained MCP Extension Support Matrix shows "Poll, webhook" in the Events column for Kody, one of the platforms that manage or route connections between Model Context Protocol (MCP) clients and servers. Events (`io.modelcontextprotocol/events`) is the extension for subscribing to upstream events and receiving them by poll, push or webhook. When an entry names delivery modes, only those modes are supported, so push is not among Kody's options. Plan on polling or webhooks with Kody. One more caution applies to the Events column overall: most of the listed implementations predate SEP-3415 reaching Final and track the draft specification.